`read_only` protects less than its name suggests for a memory store in a Claude Managed Agents self-hosted sandbox. It stops local changes from being uploaded to the store that Anthropic hosts. It does not stop the `bash` tool from modifying the working copy that the SDK worker (Python, TypeScript or Go) keeps under `/mnt/memory/`. After such an edit, later tool calls in the session read the altered copy until the store next changes that memory. Where the agent must not alter even its local view, disable `bash` or mount the path read-only.